Summing `usage.iterations` is the correct way to count tokens for a Claude API request that ran a server-side step such as compaction. The response itemizes that step's tokens inside `usage.iterations`. The pitfall is to read the top-level `usage` counts alone for such a request. Anyone building a cost profile from logged responses should check whether the field is present and, where it is, add up the iterations.